The Claude Console's Usage page (platform.claude.com/usage) presents token consumption in two forms. One is a chart with input and output token counts. The other is a set of usage statistics giving total input tokens and total output tokens. Those totals cover whatever filters are selected, such as a specific model, month, or API key. The page is visible to Developer, Billing, and Admin users.